`/discord:configure` is the command for the `configure` skill in the Discord plugin, which lives in Anthropic's claude-plugins-official GitHub repository and connects a Discord bot to Claude Code. The skill is user-invocable, and it has two jobs: saving the Discord bot token and reviewing the access policy. Its description lists when to use it: the user pastes a Discord bot token, asks to configure Discord, asks "how do I set this up" or "who can reach me," or wants to check channel status.

```yaml
name: configure
user-invocable: true
```